`client.organization.rate_limits.list(**params)` lists an organization's rate limits in the Anthropic Python SDK. It sends GET /v1/organizations/rate_limits and returns `SyncPageCursor[OrganizationRateLimit]`. The `client.organization.rate_limits` resource has no method other than `list`. Workspace rate limits differ in this respect, since `client.organization.workspaces.rate_limits` also has an `update` method. In the code, `client` is the SDK client.

```python
page = client.organization.rate_limits.list()
```